Leadership tends to want evidence before extending a coding assistant to more teams: a high-level view of its effect on development velocity, hard figures on return on investment, and a side-by-side look at alternatives like Cursor and Copilot. For Claude Code used through a Claude Console organization on the Claude API, exported metrics for all three needs can come from the Claude Code Analytics API, an Admin API endpoint serving daily aggregated usage data.